Claude Tag Bundles attached directly to a Slack channel don't come off when its settings are cleared; removing them takes a detach for each Bundle. Claude's on or off state, by contrast, comes from inheritance once the clearing is done. Both points describe the aftermath of a channel reset, the way to clear a channel's settings while retaining its sessions and memory in the Claude Tag API. That API is in beta and available only to Claude Enterprise organizations.